**Lab notebook: first live trial of the unexpected-editor rule for Security posture**

**Goal.** See an alert from the rule that catches attestations recorded, changed, saved again, or cleared by someone who is not among our attestation managers. The data is Compliance API Activity Feed activity stored in our security information and event management (SIEM) system.

```
type == "org_security_control_attestation_updated"
AND actor.type != "system_actor"
AND NOT (actor.type == "user_actor" AND actor.user_id IN allowed_user_ids)
```

`allowed_user_ids` is our own list of `user_id` values. Only a listed `user_actor` or a `system_actor` escapes the rule.

**Choosing a tester.** Mateo can attest and is absent from the list, which are the two requirements.

**Choosing a control.** The first candidate already had an attestation, so we rejected it. The second had none, but another team relies on its result. An attestation can change a control's result until it is cleared, so that one was rejected too. The third had no attestation and a result nobody depends on.

**Action.** Mateo attested to the third control, then cleared the attestation.

**Observation.** The next run raised nothing, which was unsurprising, as both activities can take a while to reach the Activity Feed. Later the activities were in the SIEM and there was still no alert.

**Cause.** Anthropic's sample query contains no time range, so we had added one, and we had based it on `created_at`. By the time the activities were stored, their creation times fell before the window.

**Fix.** The range now covers activities stored since the rule's last completed run, selected by `stored_at`, the samples' name for the time we stored an activity. That is the default for every sample rule unless the rule says otherwise, because activities can arrive late. Repeating the trial produced alerts.